**I'm using the Zoom plugin for Claude from Anthropic's knowledge-work-plugins repo. Is there a command that helps with login and tokens?**

Yes. Use `/setup-zoom-oauth`, a slash workflow in the partner-built Zoom plugin that lives in Anthropic's knowledge-work-plugins repository on GitHub. Like the plugin's other slash workflows, it is implemented as a skill, and its file is `partner-built/zoom-plugin/skills/setup-zoom-oauth/SKILL.md`.

Its stated purpose is to implement Zoom authentication correctly. The skill's description names five situations in which to use it: setting up app credentials, choosing an OAuth grant, requesting scopes, handling token refresh, and debugging auth failures. The plugin's README summarizes the workflow as "Choose the auth model, scopes, and redirect flow for a Zoom app."